"Sent for signature", "Ready to send" and "Issues to resolve first" are the three statuses that can describe a document being prepared for e-signature in Anthropic's legal plugin. After the status come next steps explaining what to expect once the document is sent, how long turnaround should take, and how to follow up if it goes unsigned for a set number of days. Both appear in the output of /signature-request, in anthropics/knowledge-work-plugins.